**Q: We're designing our own web layout for a real Zoom meeting. I assume that belongs to the Meeting SDK's component view and not the Video SDK. Correct?**

Correct. In the partner-built Zoom plugin for Claude (anthropics/knowledge-work-plugins), the `zoom-general` skill, which routes developer questions to other Zoom skills, sends a custom web UI for a real Zoom meeting to `zoom-meeting-sdk-web-component-view` and marks `zoom-video-sdk` as the wrong destination. It also gives a wording cue: when a prompt says "meeting" along with custom UI, video, layout or embed, `zoom-meeting-sdk-web-component-view` is preferred. One of the skill's own examples, `Build a custom video UI for a Zoom meeting on web`, resolves to that skill.